**Skip the homemade slug function**

Lowercasing a display name and collapsing every non-alphanumeric run into one hyphen is how Claude Managed Agents names a memory store's sandbox directory, which is why `/mnt/memory/demo-memory/` corresponds to a store called "Demo Memory". Application code should not repeat that conversion. The session's memory-store resource already returns the exact location in `mount_path` (`mountPath` in Java and PHP, `MountPath` in C# and Go). Memory stores are in beta, and Amazon Bedrock exposes them through memory tools run by the service, not through a mount.